**Usage by product table for Claude directory connectors**

Usage by product is a table in the Claude directory developer portal for a published remote MCP server. It splits the server's traffic by the Claude product that made the calls, such as claude.ai, Claude Desktop, Claude Code, and Cowork. Each row gives 7-day calls, error rate, and p50/p95/p99 latency. The table lists only a fixed set of Claude surfaces, and Anthropic's own internal monitoring traffic is left out. The metrics are in beta, computed daily, and can lag by up to 24 hours; a product row with fewer than 50 calls is omitted.